**Separating creation from evaluation**

One way to structure a multi-step feature with Claude is to split the work into two roles. One role receives the input and makes something from it, and this is the Producer. A second role checks the result against a set of criteria, and this is the Grader. Pairing a Producer with a Grader in a planned series of steps is a common workflow pattern, and its name is the evaluator-optimizer.